**A model the primary thread consults mid-turn**

Each Managed Agents session (Claude API, beta) has one primary thread, and that thread may consult another model partway through a turn. Such a model is a platform advisor roster entry. On a session thread object it is identified by the advisor model id, given as a string in `model`. You can recognize this case when the thread's `agent` has `"type": "advisor"`, the variant named `BetaManagedAgentsAdvisor`.